**Relative paths in my Claude Code skill's injected commands work early in a session and break later. Don't they run from the skill's folder?**

They don't. Claude Code runs each injected command, the `` !`<command>` `` placeholders executed before the skill reaches Claude, in the session shell's current working directory. That directory moves whenever Claude runs `cd`, so a relative path can point somewhere different later in the session. This holds for both the Bash tool and the PowerShell tool.

For paths that must resolve the same way every time, use `${CLAUDE_SKILL_DIR}` or `${CLAUDE_PROJECT_DIR}`. For example, with a script of your own named `check.sh`:

```markdown
Check results: !`${CLAUDE_SKILL_DIR}/check.sh`
```